**How to Run the Quick Checks for a Zoom Cobrowse Integration**

These steps come from the Cobrowse 5-Minute Preflight Runbook (`RUNBOOK.md`), part of the `cobrowse-sdk` skill in the partner-built Zoom plugin of the anthropics/knowledge-work-plugins repository. The runbook is designed for use ahead of deep debugging, to catch the most common Cobrowse failures quickly.

1. Request the three routes. The commands use the variable `COBROWSE_BASE_URL` as the base address:

```bash
curl -sS -i "$COBROWSE_BASE_URL/customer"
curl -sS -i "$COBROWSE_BASE_URL/agent"
curl -sS -i "$COBROWSE_BASE_URL/api/config"
```

2. Compare the output with the expected result. Both the customer page and the agent page should load, and the config endpoint should answer with valid JSON flags.

3. Inspect the backend config response and confirm that it holds the credential flags that you expect.

4. Open the customer page. It should display one Support PIN, the code that the agent uses to join, and that PIN should come from the SDK event.

5. Join from the agent page with the same Support PIN. The response should be actionable. A generic 404 does not pass this check.

While you work through these steps, you may see warnings related to browser extensions or ad blockers. The runbook advises against treating extension or adblock warnings as the root cause until API/session checks fail, so run those checks before you assign blame to the browser add-ons.